**Elicitation in the Model Context Protocol**

Elicitation is a feature of MCP (the Model Context Protocol) that lets a server pause in the middle of a tool call and ask the user for structured input. The client displays the request as a native form, with no iframe and no HTML involved. Once the user has filled the form in, the server continues the tool call. Anthropic's `mcp-server-dev` plugin describes the feature this way in the elicitation reference of its `build-mcp-server` skill.